**Max number of workspaces per Claude Platform org?**

*Planning one per project. What's the cap, do archived ones eat into it, and is it a hard ceiling?*

The default cap is 1,000 workspaces per organization. Two kinds are excluded from the count: archived workspaces and the default workspace that every organization has. So the projects whose workspaces you've archived don't consume any of the allowance.

If you try to create a workspace while at the limit, the request returns a `400` error with the message `Workspace limit reached`. The figure of 1,000 is a default, and an organization that needs more should contact its account team.